**Why is `stop_reason` "max_tokens" when the response is tiny?**

*I'm using JSON schema output on the Claude API. One response came back nearly empty, yet it says `stop_reason: "max_tokens"`. Shouldn't that only happen once the whole limit is used?*

Not with structured outputs. A response cut off by the token limit reports `stop_reason: "max_tokens"`, and it can stop before actually reaching the number you set. What you receive might be short, empty or incomplete, and it might not match your schema.

A small response is therefore no sign that the stop reason is wrong. Skip parsing, because JSON output should be parsed only on `end_turn`, and retry with a higher `max_tokens`, leaving room for about twice the expected output including thinking.